Anders looks after his company's Microsoft Foundry resource and removed an older Claude deployment last week. Accountants still see that model offered in their mail pane, and he wonders whether the removal went through.

The company uses Claude for Outlook on the Foundry direct path, where the add-in calls the Foundry resource itself. On this path, the model menu shows what the add-in found when the user signed in. A deployment removed since then stays in the menu until that user signs in again, so a lingering entry doesn't show that the deployment still exists.

If someone selects the removed model and the message fails, they can choose another model in the menu. Signing in again updates the menu, but logging out deletes saved Outlook conversations, so Anders should warn the accountants before asking them to log out.